An IT technician at a chain of dental clinics wants a script that registers new phones, looks up their details, edits them and retires old ones in Zoom Phone. He needs to know which OAuth scopes, the permission strings an app requests, go with those four calls.

The granular scopes reference in the Zoom plugin, part of Anthropic's knowledge-work-plugins repository, lists all four under the same resource name, `device`, with the action changing per endpoint. Add a device takes `phone:write:device`, Get device details takes `phone:read:device`, Update a device takes `phone:update:device`, and Delete a device takes `phone:delete:device`. Each is written with an `:admin` or `:master` suffix, so the admin-level set for his script is:

```
phone:write:device:admin
phone:read:device:admin
phone:update:device:admin
phone:delete:device:admin
```